`terraform init` fetches the Anthropic Terraform provider (beta) from the Terraform Registry once the configuration declares it:

```hcl
terraform {
  required_providers {
    anthropic = {
      source = "anthropics/anthropic"
    }
  }
}
```

Check the `source` value carefully. The provider has exactly one official address, `anthropics/anthropic`. Because a provider runs with access to your Anthropic credentials, a provider installed from a different address could read those credentials.